**How to start creating files with Claude**

File creation is the feature that lets Claude return actual files, built from a user's instructions. Claude can work from data that the user uploads, research information, or build a file from scratch, so an upload is not required to begin. These steps follow Anthropic's post of September 9, 2025, and the setting name and menu path are the ones given there.

1. **Turn the feature on.** Go to Settings > Features > Experimental and enable "Upgraded file creation and analysis".
2. **Supply the starting point.** Upload the relevant files, or describe what you need.
3. **Steer the work.** Guide Claude through the task in the chat.
4. **Collect the result.** Download the completed files, or save them directly to Google Drive.

**Choosing a first task.** Anthropic recommends beginning with something straightforward, such as data cleaning or a simple report. Complex projects, such as financial models, are better left until you are comfortable with how Claude handles files.

**A risk to know before enabling it.** In order to create and analyze files, the feature gives Claude internet access. Anthropic warns that this access may put your data at risk, and it tells users to monitor their chats closely whenever the feature is in use.